**I'm new to threat modeling with agents. How does the Cookbook's vulnerability agent handle things it can't tell from the code?**

It writes them down in section 5, "Open questions." The Claude Cookbook vulnerability detection agent recipe (April 22, 2026, Claude Agent SDK with `claude-opus-4-7`) first drafts a threat model from source alone, and that section lists what the code cannot answer. The list becomes the agenda for an interview with the application owner.

In the sample run on the test file `canary.c`, one question was who supplies `argv[1]`, the input file path. The answer decides whether the memory bugs are local-only footguns or remote code-execution primitives. Another asked what uid, capabilities or container the binary runs as, which sets the blast radius of a successful exploit.